`start_return` is the tool that the `returns` skill tells the agent to use for starting a return in the support desk example of Anthropic's anthropics/single-agent-loop-kit repository. The example is built around Tamberwick Home, a made-up company. According to the skill, "The tool checks the policy itself and refuses when an order does not qualify, so there is no separate eligibility step." The agent calls `start_return` without first running its own check of whether the order can be returned.